`owner-liveness-sweep`, the action in anthropics/claude-plugins-community that checks the plugin marketplace's external github.com entries, detects six classes of finding, each with an assigned severity:

- `identity_changed` fails the run.
- `owner_missing` is reported.
- `repo_moved` is reported.
- `repo_missing` is reported.
- `unbaselined` is info.
- `baseline_orphans` is info.

Of the six, only the first makes the run fail.